The description of the `pia-generation` skill, part of the privacy-legal plugin in anthropics/claude-for-legal, lists the requests it is meant for. It applies when a user says "write a PIA", "privacy impact assessment for", "do we need a PIA for this" or "privacy review this feature". It also applies when the user describes a new data processing activity. PIA stands for Privacy Impact Assessment.